**My Claude stream went quiet and then failed. Is that a setting?**

*I'm streaming from a Go service. The stream started fine, nothing arrived for several minutes, and then it errored. Can I make it more patient?*

That matches the stream idle timeout in the Anthropic Go SDK. By default, once a stream has started, it fails after 5 minutes without data. The limit measures silence, so it isn't a cap on the stream's total length.

To change it, pass `option.WithStreamIdleTimeout()` either to the client or to a single request. A value of `0` removes the limit:

```go
client := anthropic.NewClient(
	option.WithStreamIdleTimeout(0), // no idle limit
)
```

If you also want a bound on the whole call, pass a context with a timeout.